**Q: Three complaints since adopting Claude Opus 5.6: search costs rose, a contract review felt thin, and the coding agent acts before explaining. Bugs?**

These match working-style differences from Claude Opus 5.5, and a prompt can adjust each one:

- **Research:** With search or document tools, Claude Opus 5.6 might read more, sometimes more than the task needs. If that raises costs, ask it to keep research focused.
- **Writing:** It's more concise, and in rare cases too terse for detailed work such as legal review. Ask for full detail.
- **Plans:** In agentic coding, it might call tools before saying what it plans. Ask for progress updates.

Apply these prompts in new conversations. That avoids editing earlier turns, which on Claude Opus 5.6 can return a 400 error when thinking blocks are sent back.